Priya builds a booking site, and after every change she switches from her terminal to the browser, clicks through the checkout form, copies red errors out of the console, and pastes them back into Claude Code. She wants the assistant to do the clicking and reading itself.

Claude Code can do that through its integration with the Claude in Chrome browser extension, which gives it browser automation from the Claude Code CLI or the Claude Code VS Code extension. The integration is meant for testing web apps, debugging with console logs, automating form filling, and extracting data from web pages. Priya needs extension version 1.0.36 or later, a direct Anthropic plan (Pro, Max, Ultra, Team, or Enterprise), and a `/login` sign-in. In the CLI she then starts a connected session:

```bash
claude --chrome
```